**The advisor nudge is application code**

The mid-conversation nudge is a prompting pattern that you build into your own agent loop around Claude's advisor tool (beta, Messages API, header `advisor-tool-2026-03-01`). That tool lets a faster executor model ask a more capable advisor model for strategic guidance, and the nudge targets executors that ask too seldom. Its trigger is a Haiku executor whose first assistant turn includes no advisor call. Your loop then appends a brief reminder as an additional user message, which the executor reads before producing its second assistant turn. Opus executors should not be nudged.